**If I let an optimizer hillclimb my Claude app on quality, won't it keep cost reasonable along the way?**

It won't, unless cost is written into the objective. An optimizer improves exactly what you register. In one measured search, a quality-only climb raised cost per deliverable by 75%. When you want lower cost subject to quality, three adoption gates are the objective, and they belong in the plan sign-off. The quality band requires the held-out score to stay within a named band of the incumbent configuration. The cost margin requires the candidate to be strictly cheaper beyond a registered margin, at the stated pricing basis. The mechanism gate requires the predicted cause of the saving to appear in the measurements. A change is adopted only if all three pass.